A trainer who runs workshops on writing instructions for AI gets a question from a participant: why would one opening line turn a hesitant model into one that answers, and when would it help?

The line is "Here is the most relevant sentence in the context:", which Anthropic placed at the start of Claude 2.1's response. In its December 6, 2023 article "Long context prompting for Claude 2.1," Anthropic explained that the line directs the model to look for relevant sentences first. Doing so overrides Claude 2.1's reluctance to answer based on a single sentence, especially one that appears out of place in a longer document. Anthropic also stated the condition: it found that the update produced very different outcomes in cases where Claude 2.1 was capable of giving an answer but hesitant to do so.